**Q: Testers caught our Claude product-support bot describing a warranty term that appears nowhere in the material we gave it. Fix?**

An invented detail like that is a hallucination. The remedy that Anthropic recommends for a Claude support chatbot is grounding, which means tying each response to the information that you provided. Two things do that work: fact-checking mechanisms, which you implement, and citations, which link an answer to the provided material it draws on. Anthropic's cookbook has a recipe on using citations.

A related guardrail is worth adding for this case: cross-check information by verifying that the agent's responses align with your company's policies and known facts.